**When does the MongoDB Atlas fraud-review agent hand a case to a person?**

*I'm adapting the Claude Managed Agents cookbook and want the exact triggers for human review.*

For transactions that pass the mandate check, the system prompt lists four triggers, and any one of them requires the `escalate` tool instead of `record_decision`:

- The amount is a structuring amount, defined as $4,900-$4,999.
- The amount is high-value (>= $50,000) and the agent would otherwise approve it.
- The `detect_fraud_ring` tool reports `suspicious_patterns`.
- The agent's confidence is medium (~75-85).

An `escalate` call includes a `recommended_decision` and a short reason for the reviewer. Note the condition on the second trigger: a large amount forces escalation on its own only when the agent would approve. Clear-cut cases that match none of the four are recorded directly as approve or reject with `record_decision`.